**Turning on todo tracking for a model that lacks it**

Only Claude Opus 4.7, Claude Sonnet 4.6, Claude Haiku 4.5 and earlier models get todo-list tools such as `TaskCreate` and `TaskUpdate` by default. To enable them elsewhere in the Claude Agent SDK, any one of three settings is enough. An environment variable, `CLAUDE_CODE_ENABLE_TODO_TOOLS=1`, can go in the `env` option. A single tool name can go in `allowed_tools` (Python) or `allowedTools` (TypeScript). The tools can also be listed in `tools`, but built-in tools left off that list become unavailable to the session, so include the others you use.

```python
options = ClaudeAgentOptions(env={"CLAUDE_CODE_ENABLE_TODO_TOOLS": "1"})
```